Before building a request, a client can ask the Claude Models API two things through `GET /v1/models` or `GET /v1/models/{model_id}`. One is whether the model accepts the web search and code execution tools, which `capabilities.server_tools` began answering on October 6, 2026. The other is whether thinking can be turned off with `thinking: {type: "disabled"}`. That answer became available on October 5, 2026, under `capabilities.thinking.types.disabled`.